**In Anthropic's KYC Screener template, what can the component that opens the onboarding files do, and what does it hand back?**

That component is `doc-reader`, the one tier of the KYC Screener managed-agent template (in the `anthropics/financial-services` repository) that comes into contact with onboarding documents, which the template regards as untrusted. Its permissions are narrow: it has the `Read` and `Grep` tools only, and it has no connectors at all. It therefore has no `Write` or `Edit` tool and no link to the screening service. What `doc-reader` returns is JSON that is capped in length and validated against a schema.